**Renamed `agents/helper.md` to `agents/triage.md`, applied, and now there are two agents in my Claude workspace. How do I clean up the old one?**

Run `ant apply` with `--prune`:

```bash
ant apply --prune .
```

To `ant apply`, a renamed file declares a new resource. The old agent is still listed in the lockfile, `claude-lock.json`, but no file declares it anymore, so it stays in place. Deleting a file behaves the same way: you get a warning and the resource remains.

`--prune` removes resources that are in the lockfile but no longer declared in any file. Removal means archiving for an agent and the other resource kinds, except skills, which are deleted. Adding `--dry-run` prints the plan without changing anything, if you want to review it beforehand.